Building the tool search tool in Java includes one step between `builder()` and `build()`: stating the tool's type. The memory tool's builder is left empty, but the Anthropic Java SDK's tool search builder receives a type constant. On a non-beta Claude API request sent with `client.messages()`, the call looks like this:

```java
.addTool(ToolSearchToolRegex20251119.builder().type(ToolSearchToolRegex20251119.Type.TOOL_SEARCH_TOOL_REGEX_20251119).build())
```

The full name of the constant is `ToolSearchToolRegex20251119.Type.TOOL_SEARCH_TOOL_REGEX_20251119`.